**Pinning `version` in a Claude Code plugin manifest**

The manifest's `version` field comes first when Claude Code computes the version of a plugin in a marketplace added by source (for source types other than `command`). A manifest containing this pin holds every user on the cached copy until the author changes the string, no matter how many commits are pushed:

```json
{
  "version": "1.0.0"
}
```

An author who wants users to track commits should leave `version` out of both the manifest and the marketplace entry.